**Voice input and cloud sessions fail on the office network**

A network administrator, Viktor, receives two complaints from developers who use Claude Code in VS Code behind the company proxy. One can't speak her prompts, and the other can't see his list of cloud sessions. The tickets look unrelated.

In the Claude Code VS Code extension, these messages belong together when they appear behind a proxy:

```
Dictation error:
Couldn’t load cloud sessions
Cloud sessions could not be loaded
```

The first concerns dictation, and the other two concern the extension's Cloud tab. Seen behind a proxy, all three point to one troubleshooting case: dictation or the Cloud tab failing behind a TLS-inspecting proxy. Viktor can group the tickets and begin by finding out whether the developers' traffic passes through a proxy that inspects TLS.